WAVE and WAVE_DEEP cap how many queries, the self-contained questions a judge writes for workers, each round of `/math-proof:siege` may hold. WAVE defaults to 4 and applies to rounds before ESC_ROUND, the escalation round. WAVE_DEEP defaults to 10 and applies from ESC_ROUND on. Both are maximums, and both are settings of this skill in the math-proof plugin for Claude Code.